The `category` and `status` fields of an open item in the international-expansion skill's tracker each take a value from a fixed list. The skill, which belongs to the employment-legal plugin in Anthropic's claude-for-legal repository, defines them in its YAML template as follows:

```yaml
    category: [structure / tax / finance / hr / outside-counsel / compliance]
    status: [open / in-progress / done / blocked]
```

That gives six categories for the kind of work involved and four statuses for how far it has progressed.